The contents of `models` in a Rate Limits API entry on Claude Platform depend on who is asking. The field names the model IDs and aliases that count against a rate limit group, but it covers only the models that the organization has access to. As a result, the list for the same group can differ among organizations, and a copy taken from one shouldn't be assumed to hold for another.